**Getting current data from Claude by asking a timely question**

Someone who wants to know about upcoming meteor showers, or the newest progress in quantum computing, needs information that is current. Put to a supported model such as Fable 5.2 or Sonnet 5 in the Claude apps, this kind of question makes Claude go to the web for up-to-date data. The feature at work is web search, switched on from the "+" button in the chat window. The new Claude experience has no such toggle and searches when it helps. Team and Enterprise members need an Owner or Primary Owner to enable it first.